**`'stream' => true` on the Guzzle client for `createStream()` (Claude API PHP SDK)**

`'stream' => true` belongs in the Guzzle client that is passed as `'streamingTransporter'` when a `createStream()` call in the Claude API PHP SDK gets a per-request timeout. Omitting it has two consequences: no data arrives until the entire response has, and the timeout then applies to the whole stream. The key must be `'streamingTransporter'`, as `'transporter'` is ignored on that call.

```php
use GuzzleHttp\Client as GuzzleClient;

$stream = $client->messages->createStream(
    model: 'claude-opus-5-6',
    maxTokens: 1024,
    messages: [['role' => 'user', 'content' => 'Hello']],
    requestOptions: [
        'streamingTransporter' => new GuzzleClient(['timeout' => 5.0, 'stream' => true]),
    ],
);
```